**My Claude Tag Bundle instructions are under 10,000 characters, yet Update Bundle returns `400`. I thought that was the limit?**

The limit is 10,000 bytes of UTF-8, not 10,000 characters, so text with multi-byte characters can exceed it while your character count looks fine. Measure the encoded size. Two other conditions also produce `400` in the Claude Tag API (beta, Claude Enterprise only). One is text that is non-empty but has no visible character, such as white space alone. The other is text holding hidden characters, for example control characters, directional formatting characters, or runs of invisible characters. If the byte count is within the limit, inspect the text for those.